**Skill scanning doesn't see edits made on disk**

Skill scanning in Claude Desktop on third-party (3P) has a model check skills and plugins that users save in the app. It doesn't cover changes that someone makes directly to the files of a skill or plugin on disk. For example, if a person opens one of a skill's script files outside the app and edits it there, that edit isn't scanned.